**My `SKILL.md` starts with a heading. Is that enough?**

*Beginner question. I wrote the skill as ordinary Markdown with a title and instructions. Will the Plugins API take it?*

It needs frontmatter first. Every `SKILL.md` in a Claude Enterprise Plugins API upload must have valid YAML frontmatter that provides both `name` and `description`:

```markdown
---
name: meeting-summary
description: Summarizes meeting notes into decisions and action items.
---
```

Neither value may contain XML tags such as `<example>`. The rule covers skills in `skills/` and skills in any path that the manifest (`.claude-plugin/plugin.json`) lists under `skills`. If a field is missing or the YAML is invalid, creating the plugin or version fails with `400` and nothing is stored.